**It feels like I hit my usage limit sooner when I use Claude Cowork than when I just chat. Am I imagining that?**

You aren't. Anthropic confirms that agentic tasks, the multi-step jobs that Claude carries out in Cowork, consume more capacity than regular chat. Claude coordinates multiple sub-agents and tool calls to complete complex work. Sub-agents are specialized agents that handle specific tasks end-to-end. Anthropic's description of the Pro plan makes the same point, saying that Claude Cowork consumes limits faster than Chat and suggesting an upgrade for heavy usage.